By default, 10 is the limit on open dynamic workflow runs in Claude Managed Agents (beta), and a start attempted at that limit is refused. The refusal shows up as a `workflow_run.error` event with a `null` `workflow_run_id` and an `error.type` of `max_workflow_runs_error`. Code that inspects only `result.error` on `workflow_run.status_ended` will never see this type, because `workflow_run.error` is the only event that carries it.